**Design note: Claude API clients for our C#, Java, Go, and Rust services**

Four backend services need to call the Claude Messages API, each in its own language. We will use Anthropic's official client SDK in every case.

**C#.** The package is `Anthropic` on NuGet, latest version `13.25.0`. It targets .NET Standard 2.0+ and has an `IChatClient` integration.

**Java.** The artifact is `com.anthropic:anthropic-java`, latest version `3.27.0`. It follows the builder pattern, and asynchronous work uses `CompletableFuture`.

**Go.** The module path is `github.com/anthropics/anthropic-sdk-go/v2`, with `2.27.0` as the newest release. Cancellation is context-based, and the SDK uses functional options.

**Rust.** The crate is `anthropic` on crates.io at `0.5.0`. It is an async client whose requests and errors are typed. This SDK is in beta, and the Rust service's dependency notes should record that status.

**Shared behavior.** We will start from what the SDKs already include before writing wrappers. All of Anthropic's client SDKs are type safe and idiomatic for their language, and all ship with support for streaming, retries, error handling, and OpenTelemetry tracing.

**Upgrade policy.** A given SDK major version sends a single Claude API version by default. Adopting a new API version, `2026-10-21` for example, is therefore planned as a major-version upgrade of the SDK in each service. Major numbers differ by language, as 13 for C# and 3 for Java show, so each service tracks its own package.